Before letting Claude touch the school's library catalog, a librarian wants to know exactly which actions it can take on tables and entries, including removals.

The Softr connector for Claude, which works with Softr, the AI app builder, lists its tools by name. Its database and record tools include these:

```
create_database
create_table
create_field
create_record
create_records
aggregate_data
delete_database
delete_table
delete_field
delete_record
delete_records
```

The create tools cover databases, tables, fields and records, in singular and plural record forms. `aggregate_data` is the aggregation tool. The delete tools cover the same kinds of objects: databases, tables, fields and records. Because deletion is among them, the librarian may want to pick the access level with care when connecting; the choices are read-only, edit, or full access per workspace.